A code-review bot starts each pull request on Claude Haiku 5.5 and hands the difficult ones to Opus 5.5 partway through. Its history is strictly append-only, so the developer assumes the earlier reasoning is guaranteed to carry over.

Two separate checks are involved on the Claude API. Both models have preserved thinking, where a `thinking` block's `signature` records the conversation and the model that produced it. The conversation check recomputes the record of the `system` prompt, the set of `tools` and the prior messages, and requires a match. An append-only history satisfies that one.

A separate model check decides whether the current model can read the block at all. That check is what matters when a conversation switches models. The developer therefore has to treat the handoff as its own question, because unchanged history alone does not settle it.